With an afternoon to spare, a volunteer who maintains a food bank's donor thank-you script wants visibility into its Claude calls, using as little new Ruby code as possible.

A minimal OpenTelemetry setup for the Anthropic Ruby SDK has three parts. First come two requires, `"anthropic"` and `"opentelemetry/sdk"`. Next is an `OpenTelemetry::SDK.configure` block that calls `config.add_span_processor(...)`, which adds the component that hands spans (records of traced work) to an exporter. Last, the client is created with no tracing arguments at all.

```ruby
require "anthropic"
require "opentelemetry/sdk"

OpenTelemetry::SDK.configure do |config|
  config.add_span_processor(
    OpenTelemetry::SDK::Trace::Export::SimpleSpanProcessor.new(
      OpenTelemetry::SDK::Trace::Export::ConsoleSpanExporter.new
    )
  )
end

client = Anthropic::Client.new
```

This particular processor and exporter print each span to the console. The `configure` block must run before the first call that should be traced, so it belongs above the code that writes the letters.